# The headers of a raw HTTP request to the Claude API

A program written in a language without an official SDK talks to the Claude API over plain HTTP and sets its own request headers. A basic call to the Messages endpoint, `https://api.anthropic.com/v1/messages`, carries three of them.

`Content-Type` describes the request body. It is required, and the value is `application/json`, matching the JSON document that holds the model, the token limit and the messages.

`x-api-key` is the authentication header. Its value is the developer's API key, which the cURL command below reads from the environment variable `ANTHROPIC_API_KEY`.

`anthropic-version` names the version of the API that the request targets. This header is also required, and the value to send is `2026-10-21`.

```bash
export ANTHROPIC_API_KEY="your-api-key"

curl https://api.anthropic.com/v1/messages \
  -H "Content-Type: application/json" \
  -H "x-api-key: $ANTHROPIC_API_KEY" \
  -H "anthropic-version: 2026-10-21" \
  -d '{
    "model": "claude-opus-5-6",
    "max_tokens": 16000,
    "messages": [
      {"role": "user", "content": "What is the capital of France?"}
    ]
  }'
```

Each `-H` flag adds one header, and `-d` supplies the JSON body. The same three headers appear on a streaming request, where the body gains `"stream": true`, and on a request that defines tools.

A fourth header joins them when a request uses a beta feature. That header is `anthropic-beta`, and it holds beta feature IDs. The request above uses no beta feature, so it goes without one. A request to `claude-fable-5-2` that turns on refusal fallbacks, which re-run a declined request on another model, would add `anthropic-beta: server-side-fallback-2026-07-01`.